**Pre-launch checklist for a Claude Managed Agents client that approves tool calls**

A Managed Agents client reads session events from a stream and answers permission requests with `user.tool_confirmation` events. Check each item before shipping.

- [ ] **The approval branch tests the event.** It fires on `event.evaluated_permission === 'ask'` and ignores which `permission_policy` was configured. That one test catches `always_ask` calls and `auto` calls that the server left undetermined. It also skips calls that the server denied under `auto`, where a confirmation gets a 400.
- [ ] **Every pending call gets its own answer.** If three tool-use events arrive marked `ask`, the client responds three times, and each confirmation puts the `event.id` of its own event in `tool_use_id`.
- [ ] **Allowed custom tools are executed.** For an `agent.custom_tool_use` event, `result: 'allow'` is permission and nothing more. The client's own code still has to run the call.
- [ ] **Evaluations are recorded.** The client writes `event.evaluation`, meaning its `type` and `reason_code`, to an audit log.
- [ ] **Unfamiliar values are survivable.** Code that inspects the evaluation branches on the values it knows and passes any other `type` or `reason_code` through.
- [ ] **Cancellation waits for the right event.** After sending `user.interrupt`, the client keeps reading and leaves the loop at only two points, shown here in TypeScript:

```ts
for await (const event of stream) {
  if (event.type === 'session.status_terminated') break
  if (
    event.type === 'session.status_idle' &&
    event.stop_reason.type !== 'requires_action'
  ) break
}
```

- [ ] **A `requires_action` idle keeps the loop open.** That stop reason means the agent is waiting on a client-side event, so the session is not finished.